Lena already maintains a Model Context Protocol (MCP) server with tools for looking up warehouse stock and reserving pallets. She wants a clickable stock screen for the logistics staff, and her draft plan lists a new API, a login layer and code to keep the page's state in sync with the chat. That looks like weeks of plumbing.

An MCP App avoids most of it. MCP Apps are interactive HTML interfaces rendered inside an MCP host such as Claude Desktop, and data flows in both directions. The app can call any tool on the MCP server, so her existing reservation tool can sit behind a button. The host, in turn, can push fresh results to the app. A standalone web app would need its own API, authentication and state management, while an MCP App gets this through existing MCP patterns.